`anthropic.TextDelta` is the Anthropic Go SDK type that holds a piece of streamed text from Claude, in its `Text` field. It is reached through two type switches: one on the event, matching `anthropic.ContentBlockDeltaEvent`, and one on that event's `Delta`. The `event` below comes from `stream.Current()` on a `client.Messages.NewStreaming` stream:

```go
switch eventVariant := event.AsAny().(type) {
case anthropic.ContentBlockDeltaEvent:
	switch deltaVariant := eventVariant.Delta.AsAny().(type) {
	case anthropic.TextDelta:
		print(deltaVariant.Text)
	}
}
```